An agent that worked on Tomás's laptop has been moved to a new build machine, and it can no longer use the external tools he configured. He doesn't know where to begin looking.

Those tools come from Model Context Protocol (MCP) servers configured in the Claude Agent SDK, and such servers can fail to connect for various reasons. The server process might not be installed, the credentials might be invalid, or a remote server might be unreachable.

Each cause suggests a check. For a server started with `npx`, Tomás verifies that the package exists and that Node.js is in the PATH. For credentials, he makes sure the required tokens are set. For a remote HTTP or SSE server, he checks that the URL is reachable and that firewalls allow the connection. The `init` system message at the start of the query shows which server failed.